**Q: What did the December 2026 releases of the Anthropic PHP SDK add for analytics on plugins, connectors and users?**

Two releases extended analytics. Version 1.22.0, released on 2026-12-16, added plugin IDs to organization plugin analytics.

Version 1.23.0, released on 2026-12-18, made two per-user additions. User analytics gained connector file upload and download counts, and the analytics users report gained each user's tagged request count.

A dashboard that only needs plugin IDs can use 1.22.0. One that shows how many files were uploaded or downloaded through connectors, or how many tagged requests each user has, needs 1.23.0.